During a reorganization, a home-appliance maker's migration tool invites new staff and moves existing staff between teams. It fires requests as fast as it can, and soon responses come back as 429 Too Many Requests.

That status means an Admin API rate limit was exceeded, and two limits apply to this Claude Enterprise (claude.ai) job. Invite creation, `POST /v1/organizations/invites`, is allowed 1,200 requests per hour. The remaining Admin API endpoints share one limit of 100 requests per minute for each organization, so member lookups, group reads and group membership changes all count toward the same total.

The developer splits the work into two queues. The invite queue stays under 1,200 an hour, and the queue for everything else stays under 100 a minute, leaving room for other tools that call the API for the same organization.